**What `inferenceMaxTokensPerWindow` counts**

`inferenceMaxTokensPerWindow` sets a token limit in third-party deployments of Claude Desktop. Version v6.6395.0 (2026-11-17) changed the limit, along with the figures in Settings > Usage, to also count two more things: Auto mode's built-in safety check and requests that were stopped. People reach the limit sooner as a result, most of all in Auto mode, the permission mode that runs that check.